The host of a pub-trivia game is Claude with a one-sentence system prompt, and players type answers of two or three words. Its developer asked for caching on every call and suspects a bug, because the opening rounds cache nothing.

The game runs on a message thread, the beta Claude API feature (header `message-threads-2026-08-12`) that keeps a conversation on the server so each request carries only new messages. A top-level `cache_control` of `{"type": "ephemeral"}` asks for prompt caching on each turn of the thread. Asking isn't sufficient on its own: nothing is cached until the full conversation, counted together with `system` and `tools`, reaches the minimum cacheable length.

The length that matters is the whole conversation's, not the small continue request's. The developer should keep sending the identical `cache_control` value on every request, since it's a fixed field of the thread.